**New here. I have saved chats from several older Claude models. If I resume them on Claude Opus 5.5 or Claude Sonnet 5.5, which ones hold on to their reasoning?**

It depends on whether the new model reads thinking blocks, the saved reasoning in your history, from the model that wrote them.

Resuming on Claude Opus 5.5 keeps reasoning from Claude Opus 5, from earlier Opus, Sonnet and Haiku models, from Claude Sonnet 5.5 and from Claude Haiku 5.5.

Resuming on Claude Sonnet 5.5 keeps reasoning from Claude Sonnet 5, Claude Opus 4.8, Claude Haiku 4.5, earlier models and Claude Haiku 5.5. It loses Claude Opus 5 and Claude Opus 5.5 blocks.

Neither model reads Claude Fable or Claude Mythos blocks. These rules hold on the Claude API and every platform that offers both models involved.